**Where `SKILL.md` goes in a zipped skill for Claude for Microsoft 365**

An admin who zips a skill for delivery through a bootstrap endpoint has two valid layouts: `SKILL.md` sits at the top level of the archive, or inside one folder that contains the archive's entire contents. The Claude for Microsoft 365 add-in looks in those locations. A zip whose `SKILL.md` is absent or empty, and likewise an empty skill file, leads to the `reason` `no SKILL.md` in the `Bootstrap skill failed to load` OpenTelemetry record. A file that begins as a zip but proves unreadable as one gets `invalid zip`.